A software vendor sells a contract-review product built on Claude in Google Cloud. Several of its clients have asked whether they can get the arrangement where encrypted copies of prompts and responses are kept in cloud buckets. The vendor's engineer starts working through the ordinary setup for Google Cloud's Agent Platform, assuming that one procedure serves everyone.

The feature in question is Enterprise Frontier Safeguards (EFS), which is in beta, and the engineer is following the wrong path. Anthropic provides a separate set of instructions, the Google Cloud setup steps for platforms, for a company that wants to offer EFS to its own customers. Those steps replace the standard Agent Platform setup in this case.

The deciding question is whether EFS is being offered onward to customers. Since the vendor intends exactly that, it should switch to the platform setup steps.